A city library's reading-recommendation kiosk uses Claude Sonnet 4.6. Its developer considers stepping back to an older Sonnet to save money, on the theory that last year's versions are discounted.

Anthropic lists no discount there. Claude Sonnet 4.6, Claude Sonnet 4.5 and Claude Sonnet 4 have the same five prices per million tokens (MTok):

- Base input: $3
- Writes to the 5-minute prompt cache: $3.75
- Writes to the 1-hour prompt cache: $6
- Cache hits and refreshes (reads from the prompt cache): $0.30
- Output: $15

The older two are also harder to reach. Claude Sonnet 4.5 is retired, except on Amazon Bedrock (`bedrock-runtime`), and Claude Sonnet 4 is retired, except on Claude Models on Google Cloud (Google managed). Lower per-token rates are found on newer versions: Claude Sonnet 5.6 costs $2 / MTok for input and $10 / MTok for output.